A consultant who handles books for several crypto companies copies a wallet's numeric ID from old notes and asks Claude Code to change that wallet's settings. TRES Finance rejects the call with the message "does not exist for organization".

According to the tres-settings-management skill in the TRES Finance plugin, this error means the internal account ID, the number TRES uses to scope settings to a wallet, was not found in this org. The skill's fix is to verify the wallet address and re-resolve it. Re-resolving means looking the address up again through the TRES MCP GraphQL API:

```graphql
query {
  internalAccount(identifier: "0x...") {
    results { id name identifier parentPlatform }
  }
}
```

The `id` that comes back is the value to pass as `internalAccountId` in platform settings mutations.